`buildAndRegisterGlobal()` is the last call in the `Sdk::builder()` chain from `OpenTelemetry\SDK\Sdk`, and it registers an OpenTelemetry tracer provider globally for use with the Anthropic PHP SDK. Two calls precede it: `setTracerProvider($tracerProvider)` supplies the provider, and `setPropagator(TraceContextPropagator::getInstance())` supplies the trace context propagator. After the chain runs, an `Anthropic\Client` is created with a plain `new Client()` that carries no tracing options.

```php
use Anthropic\Client;
use OpenTelemetry\API\Trace\Propagation\TraceContextPropagator;
use OpenTelemetry\SDK\Sdk;

Sdk::builder()
    ->setTracerProvider($tracerProvider)
    ->setPropagator(TraceContextPropagator::getInstance())
    ->buildAndRegisterGlobal();

$client = new Client();
```